When an Airflow pipeline fails, the engineer needs the underlying cause, and when a new DAG (Airflow's pipeline definition) is being written, it helps to have the work checked along the way. A Claude marketplace listing addresses both needs among its key capabilities: deep failure diagnosis with root cause analysis, and a structured DAG authoring workflow with validation checkpoints. The plugin behind that listing is Astronomer Data Agents.